Some requests at a bookshop chain reached Claude without being screened, and the developer wants to route each case to the right person: slow server, broken server, or something outside the team's control.

Inference hooks, the Claude Enterprise feature that waits for a verdict from the organization's AI security server, labels these cases in the Activity Feed. A record for a request that proceeded without a verdict gives one of three reasons:

- `endpoint_timeout`: the call to the server timed out.
- `endpoint_error`: any other problem calling the server.
- `internal_error`: a failure on Anthropic's side.

Grouping records by reason separates trouble reaching the server from failures at Anthropic. These records exist only while **Enforce verdicts** is on and **Mode** is **Allow the request**. None are written while the circuit breaker, which halts enforcement after sustained server failures, is tripped.